**Responding when Claude sends an ID that finds no record**

A tool such as `add_room` on an MCP (Model Context Protocol) server may receive an `event_id` from Claude that no longer leads anywhere. The event may have passed the server's time limit for unfinished records, or the ID may not match any saved event. The server should answer so that there is a clear way forward. For an expired or unmatched handle, which is the MCP term for this kind of ID, the right response is an error message stating what to do next.